**Q: My `anthropic.environment.work` spans from `ant beta:worker poll` have no parent. Broken instrumentation?**

That's expected. In the CLI command `ant beta:worker poll`, the `anthropic.environment.work` OpenTelemetry span, which covers one work item in a self-hosted sandbox, is a root span.

With the Anthropic SDK in Python, TypeScript, or Go, the parent depends on your application. The environment worker and the work poller are the SDK helpers that claim work items, and the span's parent is whichever span is current in the application when the helper gets the work item. If no span is current at that moment, the work span has no parent there either. To nest work spans under a span of your own, make sure it's current at the time the work item arrives.